When a user names two competitors, or asks how one brand compares with another, the AdWhispr Ads & Marketing Agent plugin has an item intended for the request. It lines up the two ad strategies by the angles each relies on, format mix, longevity and ad volume. The plugin's Claude marketplace listing calls this item brand-vs-brand.